A pull request lands on Marcus's desk with the login client's secret and a database connection string pasted into a config file in plain text. The junior developer who wrote it says the service has to get those values from somewhere.

For the Claude apps gateway, secrets such as `client_secret`, `jwt_secret` or `postgres_url` shouldn't be written directly in `gateway.yaml`. The file supports two reference forms, which the gateway resolves at boot: `${VAR}` for an environment variable and `${file:/path}` for a file at an absolute path.

```yaml
oidc:
  client_secret: ${OIDC_CLIENT_SECRET}
store:
  password: ${file:/run/secrets/db-password}
```

Marcus asks for references like these. He notes two conditions in his review: boot fails if a referenced variable is undefined, and a `${file:/path}` reference must be the field's entire value.